The job-post-builder skill in Anthropic's Small Business plugin specifies both the subject line and the message of the DocuSign envelope that carries an offer letter. Claude sets the subject to:

`Offer of Employment — [Role Title] at [Company Name]`

It then adds a warm two-line message that addresses the candidate by first name. The message says the company is pleased to extend the offer, asks the candidate to review and sign when they can, and welcomes questions.